**Keeping or replacing the permission mode of a resumed session**

To come back to a Claude Code session in the permission mode it had before, resume it from a terminal and leave out `-p`. Use `claude --continue`, `claude --resume <session-id>`, or `claude --resume <name>` with a name matching exactly one session. Some exception cases don't get the old mode back. To replace the mode that would be restored, add `--permission-mode` or `--dangerously-skip-permissions`:

```bash
claude --continue --dangerously-skip-permissions
```